**Editor's markup: fixing a draft wiki entry about Claude Opus 5**

A teammate drafted three sentences for an internal wiki. Each one needs a correction before it is published.

**Draft:** "The system card is the prompt that Claude Opus 5 runs with in the chat app."

**Markup:** This merges two documents. The prompt that Claude Opus 5 uses on claude.ai and in the Claude apps is the *system prompt*. The *system card* is a different publication, found at https://www.anthropic.com/claude-opus-5-system-card, and its subject is safety evaluations and deployment decisions. Give each its own sentence.

**Draft:** "Nobody outside Anthropic can see the system prompt used on claude.ai."

**Markup:** The text is public. Anthropic lists it in the system prompts release notes, and the Claude Opus 5 entry is at https://platform.claude.com/docs/en/release-notes/system-prompts/overview#claude-opus-5. Link to it, and say where the prompt applies: claude.ai and the Claude apps.

**Draft:** "Model ID, alias and snapshot are three words we use loosely for the model's name."

**Markup:** Loose use will mislead readers who write configuration. State the concrete identifiers first. Claude Opus 5 is `claude-opus-5` on the Claude API and `anthropic.claude-opus-5` on Amazon Bedrock. For definitions, send readers to the page titled "Model IDs and versioning" (https://platform.claude.com/docs/en/about-claude/models/model-ids-and-versions), which explains how model IDs, aliases and pinned snapshots each work.

**Revised entry:** "Claude Opus 5 (`claude-opus-5` on the Claude API) has a published system prompt for claude.ai and the Claude apps, and a separate system card covering safety evaluations and deployment decisions. Naming terms are explained in Model IDs and versioning."